**List Agent Versions (Amazon Bedrock)**

List Agent Versions is an endpoint documented on the "Versions (Amazon Bedrock)" page of Anthropic's beta API reference. It is called with the HTTP method GET and lists the versions of one agent. The agent is selected by `agent_id`, a path parameter, meaning that its value is written into the URL path in place of the braces.

```
GET /anthropic/v1/agents/{agent_id}/versions
```

In this Amazon Bedrock form, the path begins with `/anthropic/v1/agents` and ends with the `versions` segment.